One PR review job in Claude Code can run nightly, start from a deploy script, and react to new pull requests. A cloud scheduled task (research preview, earlier named a routine) does this by combining triggers. Recurring runs use **Schedule** with a preset frequency, repository activity uses **GitHub event** with a repository, an event, and optional filters, and on-demand calls use **API**. All three are chosen in the **Trigger** row of the **New scheduled task** dialog, where the **+** at the row's end combines them.